A student, Oskar, has a side project that lives only on his laptop and has never been connected to a git host. Claude Code's `/security-review` fails there, because it diffs the branch against `origin/HEAD`, the ref recording the `origin` remote's default branch, and his repository has no remote.

He adds one with `git remote add origin <url>` and fetches before creating the ref. His new remote is empty, so he pushes his branch first and names that branch in the set-head command:

```text
git remote add origin <url>
git fetch origin
git push -u origin HEAD
git remote set-head origin <branch>
```

One consequence affects his first review. With an empty remote, `origin/HEAD` now points at the branch he just pushed, so `/security-review` sees an empty diff until his branch diverges from it.